Maurice Rochau, Senior Product Manager at Grafana Labs, said that with the Claude-powered Grafana Assistant, "CTOs and CEOs can query their data like a seasoned SRE." An SRE is a Site Reliability Engineer. Anthropic's case study on Grafana described the effect for customers as a shift from reactive to proactive observability: teams receive analysis and recommendations that identify problems before they escalate, instead of manually investigating issues when they arise.